**Q: "Offline access" came up in a Claude login design doc I inherited. What does it buy us, and do we need it?**

It lets your app obtain new ID tokens after the original sign-in. In signing in with Claude, a beta feature, you ask for offline access when you want that ability, for example to check later that the user's access hasn't ended.

A sign-in that includes offline access creates what is called a sign-in connection. Either party can end that connection: you as the developer, or the user. You need it if your design depends on getting new ID tokens later.